Claude Managed Agents is not eligible for HIPAA. The status applies to all Managed Agents sub-features, and that includes self-hosted workers, the processes that claim sessions from a work queue and run their tool calls in a sandbox you host. Managed Agents is in beta on the Claude API and Claude Platform on AWS. Its zero data retention status has an exception for self-hosted Managed Agents under Legacy ZDR, but its HIPAA status lists no exception.